# Decision guide: how a Claude for Manufacturing skill hands over its output

The Claude for Manufacturing plugin keeps its delivery rules in `shared/artifact-style.md`, the house style for the HTML pages (artifacts) that its skills produce. Four questions settle most delivery choices.

**Is the output a controlled document?** An NCR (nonconformance report), an 8D, a quote or a supplier RFQ package uses the plant's or the customer's template. The house look is never applied to it.

**Is it a published dashboard?** The two live dashboards, Operations and the Quality Register, are published to the user's own Claude artifact store. Once a dashboard is published, the run reports its URL and does not also paste the dashboard into the conversation.

**Should a file go out with the artifact?** A copy of the same page never does. The skill publishes the artifact and does not also offer that content as a downloadable `.html`. A file may accompany the artifact only when it is a genuinely different deliverable that the skill already promises. The XLSX dataset and the pulse's short Operations page are the examples that the style file names.

**Is a correction waiting for the user's approval?** This is a case where information belongs in two places. A fix that the skill will not apply without a yes is shown in chat and also on the page, in a component called the proposal block.

The short chat answer still accompanies an artifact, because the artifact is additive and never a replacement. The rule against delivering twice concerns the page itself.